The prefixes `slab/` and `safeguards-data/slab/` of a customer-held Enterprise Frontier Safeguards (EFS) S3 bucket lose object versions only through lifecycle rules, which expire noncurrent versions after 3 days. No request can permanently delete a version there while this bucket policy statement stands:

```hcl
{
  Sid       = "NobodyHardDeletesSlabVersions"
  Effect    = "Deny"
  Principal = "*"
  Action    = "s3:DeleteObjectVersion"
  Resource  = ["${local.bucket_arn}/slab/*", "${local.bucket_arn}/safeguards-data/slab/*"]
}
```

The deny covers every principal, the customer's own included. To empty the bucket, remove the statement first.